Three different secrets sit in a ski resort's config file: an OAuth login for the lift-ticket system's MCP server, a fixed token for the equipment-rental shop's MCP server, and a key for a snow-report web API. The developer moving the resort's guest-services agent to Claude Managed Agents wonders whether each needs its own storage arrangement.

One mechanism covers all three. A vault in Claude Managed Agents (beta) is a store of credentials that Anthropic manages, and it holds three kinds of secret:

- MCP OAuth credentials, with auto-refresh, which suit the lift-ticket login.
- MCP static bearer tokens, which suit the rental shop's fixed token.
- `environment_variable` credentials, substituted into outbound requests at egress, which suit the snow-report key.

Each secret is added with `POST /v1/vaults/{vault_id}/credentials`, and the vault is attached to the agent's sessions through `vault_ids`.